"How can I apply this framework to my personal teaching practice?" An educator asking that about the AI Fluency Framework has a course devoted to the answer. It was shaped in part by the feedback and questions that came out of the earlier course AI Fluency: Framework & Foundations. Claude Academy offers it under the name Teaching AI Fluency.